**Q: I'm mocking HTTP for tests around spend limit increase requests. The Anthropic Python SDK nests them under `spend_limits`, so I stubbed /v1/organizations/spend_limits/increase_requests, and nothing matches. What's the real URL?**

The URL doesn't follow the SDK's nesting here. These requests have their own path, /v1/organizations/spend_limit_increase_requests, with "limit" in the singular and outside /spend_limits.

`client.beta.organization.spend_limits.increase_requests.list(**params)` sends GET /v1/organizations/spend_limit_increase_requests and returns `SyncPageCursor[BetaSpendLimitIncreaseRequest]`. To read one request, `client.beta.organization.spend_limits.increase_requests.retrieve(spend_limit_increase_request_id)` sends GET /v1/organizations/spend_limit_increase_requests/{spend_limit_increase_request_id} and returns `BetaSpendLimitIncreaseRequest`. Both are beta methods. Point your stubs at those two paths.